**Script crashed before saving the response. Can I get the same one again?**

*My job called the Compliance API for Security posture results, then died before writing the file. Is there a way to replay that call?*

That response is gone. A call to the Security posture endpoint stores no result, so the endpoint keeps nothing from earlier calls. Calling again evaluates every security control at the new call time and returns a new `evaluated_at`, and the results can differ from the ones you lost.

Write the body to disk as it arrives:

```bash
curl --fail-with-body -sS \
  "https://api.anthropic.com/v1/compliance/organizations/91012d09-e48b-438e-a489-1bebfd8fa6f9/security_posture" \
  -H "x-api-key: $ANTHROPIC_COMPLIANCE_ACCESS_KEY" \
  -H "anthropic-version: 2026-10-21" > posture.json
```

The endpoint has no subresources, and any query parameter returns 400, so you have no way to ask for a past evaluation.